The work secret (`ANTHROPIC_WORK_SECRET`) is issued by Anthropic per session in Claude Managed Agents self-hosted sandboxes, arriving on the work item a worker claims. It authorizes two things: posting that session's events, and reading and writing the memory stores attached to that session. Hand it only to the sandbox that serves the session. It must stay out of container images, out of volumes shared between sandboxes, and out of logs.